`GetOwner()` and `GetAddress()` in the example below illustrate how the Anthropic Go SDK exposes the subproperties of a request union, a struct with one `Of`-prefixed field per variant. Such methods return a pointer to the value if it is present. Check the pointer against `nil`, then write through it to change the value. `AnimalUnionParam` and its nested types are illustrative.

```go
animal := AnimalUnionParam{
	OfCat: &Cat{Owner: PersonParam{Address: AddressParam{ZipCode: 0}}},
}
if address := animal.GetOwner().GetAddress(); address != nil {
	address.ZipCode = 94304
}
```